A report generator that asks the Claude API for very long answers can be rate limited on the tokens it receives, while a chat service with many tiny calls can be limited on its call count, and a document analyzer on the tokens it submits. Each is measured per minute, and exceeding any of them returns a 429. The limits involved are, in that order, OTPM (output tokens per minute), RPM (requests per minute) and ITPM (input tokens per minute).